Claude Code agent teams are best learned on tasks that have clear boundaries and don't require writing code. Suitable first jobs include reviewing a PR, researching a library, or investigating a bug. In an agent team, a lead session coordinates several independent Claude Code instances called teammates; the feature is experimental and disabled by default. Research and review tasks show the value of parallel exploration without the coordination challenges that come with parallel implementation.